Sam, a platform engineer, publishes an operations page from Claude Code. One panel is blank for his teammates and for Sam himself, although he has the tool connected.

The page is an artifact, a live page on claude.ai that calls MCP connectors (Claude Code v2.1.209 or later; Pro, Max, Ultra, Team, and Enterprise plans). If an artifact calls tool names that its connector doesn't expose, the affected sections stay empty for everyone, including the publisher. This can happen when the page names the individual tools behind a gateway-style connector that exposes only a few tools of its own.

Sam's fix is to ask Claude to correct the names and publish the page again:

```text
Fix the tool names this page calls and publish it again.
```